**Self-test: four locate-the-answer exercises about Claude Sonnet 5**

Each exercise describes a need. Name the place where the answer is published, then check the solution.

**Exercise 1.** A team plans to run ten million input tokens through Claude Sonnet 5 as a batch workload and wants the discount that applies.

*Solution.* Batch discounts are part of the full price list at https://platform.claude.com/docs/en/about-claude/pricing. Batch API requests are 50% off on input and output. Claude Sonnet 5 has a base input price of $2 per million tokens, so ten million input tokens cost $10 in a batch instead of $20.

**Exercise 2.** The same team uses prompt caching and needs the rates for cache writes and cache reads.

*Solution.* The Claude Platform Pricing page at the same address lists prompt caching rates. The rate has to be read for the specific model, because cache read prices differ between models. On Claude Sonnet 5, a cache read costs $0.20 per million tokens, a 5m cache write $2.50, and a 1h cache write $4.

**Exercise 3.** A colleague wants to read how Claude Sonnet 5 was evaluated for safety.

*Solution.* The system card is the document that presents the model's safety evaluations and the deployment decisions made for it. It is at https://www.anthropic.com/claude-sonnet-5-system-card.

**Exercise 4.** The colleague assumes that the system card sits in the `release-notes/system-prompts` area of platform.claude.com. Is that right?

*Solution.* No. That area of the docs holds the system prompt that Claude Sonnet 5 uses on claude.ai and in the Claude apps. The system card is hosted on www.anthropic.com.